**Q: How would you word instructions so `claude-opus-5-6` reasons about a multiple-choice question but doesn't explain itself in the reply?**

Tell it to do the reasoning in its thinking, which is on by default for this model, and to return only the letter. The Messages API request needs just the `user` question and a `system` prompt, with no prefilled `assistant` message at the end:

```python
import anthropic

message = anthropic.Anthropic().messages.create(
    model="claude-opus-5-6",
    max_tokens=1024,
    system="Answer with only the letter of the correct option. Work it out in your thinking first. The reply is plain text with no Markdown and holds nothing but the answer.",
    messages=[
        {
            "role": "user",
            "content": "What is Latin for ant? (A) Apoidea, (B) Rhopalocera, (C) Formicidae",
        }
    ],
)
```

Sending the work into thinking keeps explanations out of the reply. An instruction doesn't guarantee how the response starts, so check the text in code.